Keeping a record of when a tool was used in Claude Code, by which user and with what input needs only a short hook. With `timestamp` set from `date -Iseconds`, `tool_name` extracted from the input and `input` holding everything the hook received, the script adds a line whose fields are divided by pipes:

```bash
echo "$timestamp | $USER | $tool_name | $input" >> ~/.claude/audit.log

exit 0
```

Entries accumulate in `~/.claude/audit.log`, and the exit code is 0. This is Audit Logging, a security pattern in `references/advanced.md` of the plugin-dev plugin's hook-development skill.